**Q: I defined a tool with `betaTool()` and a JSON Schema in the Anthropic TypeScript SDK. Since it's type-safe, the SDK checks Claude's arguments against my schema before my code runs, right?**

No. `betaTool()`, the JSON Schema helper for the beta tool runner, gives you a type-safe definition, but the input that Claude generates is not validated at runtime. Any checks you need belong inside the tool's `run` function, the code that executes when Claude calls the tool. If you want validation from the helper itself, the recommended alternative is `betaZodTool()` from `@anthropic-ai/sdk/helpers/beta/zod`, which provides Zod validation and requires Zod 3.25.0 or higher.